**`CLAUDE_CODE_SKIP_FAST_MODE_NETWORK_ERRORS`**

`CLAUDE_CODE_SKIP_FAST_MODE_NETWORK_ERRORS`, set to `1`, makes Claude Code treat a failed fast mode availability check as available. That check is the request to `api.anthropic.com` made before fast mode is offered on the Anthropic API. The variable restores fast mode after `/fast` shows "Fast mode unavailable due to network connectivity issues", and it still honors a "disabled by your organization" response.

```bash
export CLAUDE_CODE_SKIP_FAST_MODE_NETWORK_ERRORS=1
```

The alternative fix is to allowlist direct egress to `api.anthropic.com`.